# Troubleshooting: Claude usage is higher than expected

**Symptom.** A usage bill for Claude is larger than you predicted, or you cannot tell when a rate limit will take effect.

**First check: the unit.** Claude usage is measured in tokens. The same unit applies whether you are monitoring a bill or wondering when a rate limit will kick in. If the term is new to you, Claude Academy's AI Fluency collection has "Tokens: why some inputs cost more than others". It explains what a token is, teaches you to predict how many tokens a piece of text will use, and shows how tokens encode meaning.

**Second check: the context.** Whatever Claude knows about the world reached it by one of two routes: it was baked into the model during training, or it is part of the current context. "How context affects Claude's performance and cost", in the same collection, builds on that distinction. Go to it to learn where Claude's answers come from, to find places where you might be spending more tokens than you expected, and to make the tradeoff between cost and quality on purpose.

**If the underlying picture is unclear.** "AI capabilities and limitations" is one of the starting points of the AI Fluency collection. Working memory and context limits are among its topics, together with next-token prediction, knowledge, and steerability. It aims to leave you with an accurate mental model of what large language models can and cannot do.

| Your question | Claude Academy item |
|---|---|
| How many tokens will this text use? | Tokens: why some inputs cost more than others |
| Where might my extra tokens be going? | How context affects Claude's performance and cost |
| What are the limits of a large language model? | AI capabilities and limitations |